**What does Claude get when I dictate?**

*When I press Caps Lock and talk to Claude on my Mac, what ends up in my message? I assumed it worked like leaving a voice memo.*

Claude gets text. Voice dictation, part of quick entry in Claude Desktop on Mac, converts your speech into written words in real time, so you see the transcription appear while you talk. Press Caps Lock a second time to stop, review what was transcribed, and click the arrow to send it. The transcribed text goes to Claude as part of your message, the same way as any other text input. Dictation requires macOS 14 or later and the Speech recognition permission, and its shortcut is off by default because it takes over the Caps Lock key.